# Is Identity & Access enough for your IT administrator? A Claude Enterprise decision guide

On Claude Enterprise plans, Identity & Access is an admin permission that a custom role can hold at View (read-only) or Manage. It takes effect only for members whose role is set to "Custom." Compare the administrator's duties with the lists below.

**Identity & Access is sufficient when the work involves:**

- The Groups page or the Roles page in organization settings.
- The Models page, which holds the default model and model access.
- These parts of the Organization and access page: single sign-on (SSO/SAML, group mappings, provisioning), verified domains and domain memberships, the IP allowlist, session settings, restrict organization creation, and organization merger requests.

**It falls short when the work involves the rest of Organization and access.** The permission unlocks only part of that page. Sections such as the organization name, default capability settings, and the organization-wide system prompt still require the Owner role.

**Admin permissions don't help when the work involves:**

- API key management, workspace settings, or Claude Console administration.
- Compliance API settings or security-key administration.
- Deciding which capabilities (built-in features such as chat or web search) are enabled at the organization level.

Those tasks remain with Owners and Primary Owners.

**Choosing between View and Manage.** View suits someone who needs to inspect the SSO setup or role definitions, since the same pages appear with controls disabled or read-only. Manage allows edits, including edits to groups and to the role's own definition, and it can turn on Owner access (beta). A member with Manage can therefore expand their own access, so reserve that level for trusted security and IT administrators.